# How Claude Tag reaches things outside Slack

Claude Tag is Claude working in Slack channels and DMs. When it needs something beyond the conversation, the request takes one of several paths, and each path has its own requirement.

**Web search.** A search runs on Anthropic's servers and needs no setup. It returns content from the pages it matches, so Claude can often answer a question about a page from the search results even when it can't open that page's link.

**Opening a URL.** A link is opened from the channel's sandbox, the isolated workspace where Claude runs. The sandbox reaches only the websites that the organization's setup allows, and the web search setting doesn't change that list. This is why Claude may find a page through search and still be unable to open the same address.

**Protocols.** Claude Tag's Agent Proxy carries HTTP and HTTPS and nothing else. SSH, a database's native wire protocol, or any other non-HTTP protocol can't cross the proxy to any host, so no admin can add such a connection. When the service exposes an HTTP API, an admin can add a connection for that API instead.

**Personal connectors.** In a channel, Claude can use the connectors on a person's own claude.ai account for that person's tasks, after the person allows it. These tasks need Claude Opus 5 turned on for the organization, whichever model the thread runs on, because Claude Opus 5 is the model Claude uses for the checks it runs on those tasks.

The admin in these cases is whoever manages the organization's Claude account at claude.ai, who is often not the Slack administrator.